**Application code as the main safeguard for risky steps**

Application code is the main safeguard for risky steps in a Claude API agent that uses async tools, whose results arrive later than their calls. If a deploy, refund, or payment needs an approval or a check first, the code must enforce that requirement. Claude keeps working while an async call runs, so it can call the risky tool before the approval or check has passed. Claude's reading of a tool result should not be what holds the step back.